League's finance team has more than 60 automated processes for month-end, quarter-end and payroll work that all used to be handled manually, according to Signy Roland, the healthcare software company's AVP of AI Transformation. She told Anthropic that earlier tools League tried could set up the plan or say which formula to use in a spreadsheet, but only Claude unlocked doing the work itself. For teams that don't code, Roland said, AI went from telling them how to do something to just doing it.